**View details on an SSH error card in Claude Desktop**

**View details** is a control on the error card that Claude Desktop shows when an SSH remote session fails. The text under it is one of two things to look up when troubleshooting the failure, and the card's title is the other. Either one leads to the cause and the fix. An earlier version of Claude Desktop can phrase the same message in other words, so the text on screen may not match exactly.